Amazon Bedrock and Amazon Bedrock (bedrock-runtime) don't list the same models for async tools, the Messages API feature that lets a slow Claude tool call stay open while the conversation continues. Between the two, Claude Fable 5.2, Claude Mythos 5.2, Claude Opus 5.6 and Claude Sonnet 5.6 appear only for bedrock-runtime, where support is through InvokeModel only (not Converse) and absent from AWS GovCloud. Claude Mythos 5 goes the other way and appears only for Amazon Bedrock.